A Model Context Protocol resource whose URI begins with `ui://` represents a user interface that the server has declared ahead of time. In the design accepted in SEP-1865, created 2025-11-21 and now kept as a historical record, these predeclared resources are called UI resources, and they are one of the elements introduced by the MCP Apps extension for delivering interactive interfaces to hosts.